While onboarding a payroll supplier, a procurement manager finds a single line on how data will be protected: the supplier promises "industry standard security". It sounds reassuring, and she asks counsel whether it is enough.

According to the dpa-review skill in the privacy-legal plugin of Anthropic's claude-for-legal repository, that phrase means nothing. The skill reviews Data Processing Agreements (DPAs), and when the user's company is the controller reviewing a vendor's DPA, it lists this promise as a gap. It tells Claude to require one of two things from the vendor. The first is an annex that sets out specific controls. The second is a reference to a named standard, with SOC 2 and ISO 27001 given as examples. Like all of the plugin's output, the review is a draft for an attorney to check.